**Our cleanup job removes unused-looking KMS keys. Is the Claude key at risk?**

*We prune old keys in AWS KMS on a schedule. One of them is attached to Claude. Worst case if the job catches it?*

The worst case is losing the data for good. That key is your customer-managed encryption key (CMEK), which Anthropic uses to encrypt certain data at rest. If it's deleted, Anthropic can't recover the data it protected.

Exclude the key from the cleanup job. The same consequence applies to a CMEK key held in Google Cloud KMS or Azure Key Vault. Attaching a fresh key in its place isn't a way out either, because an attached key can't be removed or replaced.